**How a GitHub token reaches the MCP server container**

A GitHub Model Context Protocol (MCP) server running in Docker needs your Personal Access Token, and the Python Claude Agent SDK example in the Claude Cookbook's observability agent notebook (September 12, 2025) delivers it in steps. You write the token into `.env` as `GITHUB_TOKEN="<token>"`. The code loads that file and reads the variable. The server config's `env` key then maps the value to a new name, and the Docker `-e` flag in `args` lists that same name: `GITHUB_PERSONAL_ACCESS_TOKEN`.

```python
import os
from dotenv import load_dotenv

load_dotenv(override=True)
github_mcp = {"github": {
    "command": "docker",
    "args": ["run", "-i", "--rm", "-e", "GITHUB_PERSONAL_ACCESS_TOKEN",
             "ghcr.io/github/github-mcp-server"],
    "env": {"GITHUB_PERSONAL_ACCESS_TOKEN": os.environ.get("GITHUB_TOKEN")},
}}
```